**Before and after: a system prompt diff for Claude Opus 5**

The diff below adapts the prompt of an agent that studies a codebase and saves an architecture overview as a Markdown file. The prompt was first written for an earlier model.

```diff
- Include a final verification step for any non-trivial task.
- Use a subagent to verify.
- Double-check your answer.
- Re-verify before responding.
+ Match the length of written documents to what the task needs: cover the substance, but do not pad with filler sections, redundant summaries, or boilerplate.
```

**First two removals.** Claude Opus 5 verifies its work unprompted, so explicit verification lines push it into over-verification. Taking them out cuts wasted tokens with no drop in quality. Look in the harness too (the code that runs the agent loop): legacy scaffolding that adds separate verification steps has the same effect and should also go.

**Next two removals.** Re-check requests compound with a behavior that Claude Opus 5 already has, since it catches and repairs its own mistakes well. The extra instruction adds cost and leaves results no better.

**A third kind of removal.** This prompt has no such line, but if thinking is disabled and a system prompt tells Claude Opus 5 not to think or not to reason, delete that rule as well. It increases the leakage of internal XML tags into the visible response.

**The addition.** Files that Claude Opus 5 writes to disk, such as reports, Markdown documents and summaries, are often longer than those from prior models. File length is a separate matter from how wordy the model is in conversation, so the overview needs a length instruction of its own.